# Choosing Flags for `quickdesign init`

`quickdesign init` is the one-time bootstrap command of the QuickDesign CLI (`@quickdesign/cli`). Run with no flags, it performs three steps: a doctor check for `ffmpeg` and `ffprobe`, an install of the bundled Claude Code skill into `~/.claude/skills/quickdesign/`, and an auth login that uses a browser handshake with terminal paste as the fallback. Because each step can be skipped on its own, the right invocation depends on the situation.

**A first setup on a personal machine** calls for plain `quickdesign init`.

**Only the skill is wanted.** Use `--skill-only`.

**The skill is not wanted.** `--no-skill` leaves just the doctor check and the login.

**The setup is scripted or runs in CI.** `--no-auth` is the flag meant for that case.

**The ffmpeg check is unnecessary.** `--no-doctor` skips it. Leaving the check in does no harm to the run, because a missing `ffmpeg` or `ffprobe` produces only a warning and install hints. The two tools matter for multi-segment video pipelines.

**Skill files already exist.** The skill step refuses to overwrite them unless `--force` is given.

**The skill belongs somewhere else.** Supply a custom target:

```bash
quickdesign init --skill-dir ~/my/skills/quickdesign
```

**The skill needs updating.** The manual method combines two flags, `quickdesign init --skill-only --force`. Users of the QuickDesign Claude Code plugin can avoid it. The plugin keeps its copy of the skill (`SKILL.md` with `references/`, `pipelines/` and `models/`) under `~/.claude/plugins/quickdesign/`, and running `/plugin marketplace update` brings in new versions. That copy coexists with one in `~/.claude/skills/quickdesign/` without conflict, and the older folder can be deleted once the plugin is installed.